**Users of our voice-note summarizer are complaining about wait times on Claude Sonnet 5.6. My manager wants to roll back to Claude Sonnet 5.5 today. Is that the right first move?**

A rollback is the last of three steps. Work through them in this order:

1. Set effort to `low` with `output_config={"effort": "low"}`. Effort is the request parameter that controls how much Claude Sonnet 5.6 thinks, and thinking takes time.
2. If responses still arrive too slowly, prompt the model to think less. Quality can drop when you do this, especially on tasks that need reasoning.
3. Run Claude Sonnet 5.5 with thinking off only when neither of those changes is fast enough. On that model, the thinking type that turns it off is `"between_tools"`.

Claude Sonnet 5.6 itself can't disable thinking.